Send, the Claude plugin that publishes HTML created in Claude as a sharable link, can capture leads, according to its Claude marketplace listing. The listing says those leads can be exported via webhook, and it names the destinations as Slack, HubSpot, Clay, Apollo, Salesforce, Attio or a CRM.